Lucía has just received a Claude API key for a recipe app she is prototyping. Before installing anything, she wants to see from her terminal which models she can name in requests.

The List Models endpoint of the Claude API shows which models are available for use, and one curl command is enough. It is a GET request to `/v1/models` with two headers: the API version, and her key sent as a bearer token.

```bash
curl https://api.anthropic.com/v1/models \
    -H 'anthropic-version: 2026-10-21' \
    -H "Authorization: Bearer $ANTHROPIC_API_KEY"
```

She sets the `ANTHROPIC_API_KEY` environment variable first. The reply is JSON with a `data` array, where more recently released models come first. By default a page holds 20 items, and the list covers `active` and `deprecated` models, leaving out `retired` ones unless they are requested.